# Calling Claude on Foundry with the Anthropic Python SDK

The Anthropic Python SDK reaches Foundry through a dedicated client class. Where a program would otherwise create an `Anthropic` client, a program that targets Foundry creates an `AnthropicFoundry` client instead. The class ships in the regular `anthropic` package, so installation is the usual command:

```bash
pip install anthropic
```

After installation, the client is imported with `from anthropic import AnthropicFoundry`.

## Creating the client

A client that authenticates with an API key is built from two arguments. The `api_key` argument holds the key. The `resource` argument holds the name of the developer's Foundry resource, such as `"my-resource"`.

## Sending a first message

The request itself is a call to `client.messages.create`. The program below passes a model name, a `max_tokens` value and a list containing one user message.

```python
from anthropic import AnthropicFoundry

client = AnthropicFoundry(
    api_key="...",
    resource="my-resource",
)

message = client.messages.create(
    model="claude-sonnet-5-6",
    max_tokens=1024,
    messages=[{"role": "user", "content": "Hello!"}],
)

for block in message.content:
    if block.type == "text":
        print(block.text)
```

## Reading the reply

The returned message keeps its output in `message.content`, which holds content blocks. Each block has a `type`. To display what the model wrote, the program walks through the blocks, tests whether `block.type` equals `"text"`, and prints `block.text` for the ones that match. Blocks of any other type are skipped by the `if` test.

To adapt the program, replace `"..."` with a real key and `"my-resource"` with the name of your own Foundry resource.